# On-call handover: an inference credential rejected on self-hosted Claude Managed Agents

This handover describes a sample shift on a self-hosted Claude Managed Agents deployment. The inference provider is the service that the server sends model calls to.

**What happened.** The provider began rejecting our server's credential, and the readiness probe started answering `503`. That is the expected result while `health.upstream_affects_readiness` is `true`, its default. The answer is separate from `not_ready`, which the probe gives during `server.shutdown_delay`, the period in which the server keeps serving after a stop signal. That delay defaults to `0s` and tops out at `5m`.

**Why the probe lagged.** The server tests its inference credential once per `health.check_interval`, and ours was at the `60s` default. We shortened it to `15s`. The setting won't go below `5s`.

**Why the log said little.** The level was `error`, and `logging.level` names the lowest level written. Its values are `debug`, `info`, `warn`, and `error`. The log also omitted the error messages of `4xx` and `5xx` responses, because `logging.errors` is `false` unless set.

**Settings file now:**

```yaml
health:
  check_interval: 15s
logging:
  level: debug
  format: json
  errors: true
```

`logging.format` accepts `text` or `json`, and we picked `json`. File edits take effect after the servers restart.

**For the next shift.** Decide whether `logging.errors` (`CMA_LOGGING__ERRORS`) should stay on. A logged error message can quote a value that the client sent, so those values can now appear in the log.